To see whether anything clashes, a developer at a network-hardware maker builds a spreadsheet of every Anthropic access program his company's organizations use. One row is the Cyber Verification Program. He plans to guess at conflicts before requesting safeguards for an internal log-analysis tool on Claude Platform.

That row has a definite answer: Enterprise Frontier Safeguards (EFS, in beta) can be combined with the Cyber Verification Program. Some other Anthropic access programs can't be combined with EFS, and guessing is the wrong way to find them. The developer should tell the company's Anthropic account team, or Anthropic support (https://support.claude.com/en/articles/9015913-how-to-get-support), which programs its organizations use.

Sending the list before applying is sensible, because the Verification Portal, where EFS applications are made, can accept one from an organization that can't use the program.